An engineer is prototyping an AI assistant that writes and runs code unattended. Her runs keep breaking, and she wants to know which failures other teams considered the most serious.

Anthropic's case study on Emergent, a company that builds autonomous coding agents, lists three critical technical challenges that Emergent faced with language models. It does not name the models involved. First, models forgot instructions within the same session, so formatting requirements were ignored minutes later. Second, they wrote partial code with comments like "rest remains the same," which made the output unusable for actual development. The third was the most problematic. Emergent's agents needed to execute hundreds of terminal commands, and models consistently failed to maintain correct syntax and parameter ordering. The engineer can check her own logs against those three failures.